**Q: I'm building a regular Windows GUI app with WinMain. Am I right that I already have the message loop the Zoom Video SDK needs?**

Yes, with one condition. According to the Zoom plugin for Claude, GUI applications using standard `WinMain` already have a message loop, but you need to make sure it is actually running. The Zoom Video SDK posts its events to the thread's message queue, and callbacks fire only when the loop retrieves and dispatches them. The standard loop, which comes after creating the window and initializing the SDK, is this:

```cpp
MSG msg;
while (GetMessage(&msg, NULL, 0, 0)) {
    TranslateMessage(&msg);
    DispatchMessage(&msg);
}
```

It must also be on the same thread that calls `joinSession()`.